**Pointing a Kubernetes server at your bucket**

Once a bucket exists for the Files API (preview), a self-hosted Claude Managed Agents server on Kubernetes has to be told where it is. Pick the value for your cloud:

```yaml
# Amazon S3
{backend: s3, s3: {bucket: <bucket>, region: <region>}}
# Google Cloud Storage
{backend: gcs, gcs: {bucket: <bucket>}}
# Azure Blob Storage
{backend: azure, azure: {account: <account>, container: <container>}}
```

That value goes under `server.config.files.store` in the server values file. The server also needs 1 GiB more memory in `server.resources`. From the chart's default, the result is `requests: {memory: 2560Mi}` and `limits: {memory: 7Gi}`.